**Function name, docstring and type hints in the MCP Python SDK**

In the MCP Python SDK, a tool's function name, docstring and type hints become the tool definition that Claude receives. The name turns into the tool's name, the docstring into its description, and the type hints supply the types in its input schema. Claude never sees the Python code itself, so write all three clearly with Claude as the reader. This example uses version 2 of the SDK, where `mcp` is the server created by `MCPServer("rooms")`:

```python
@mcp.tool(annotations=ToolAnnotations(read_only_hint=True))
async def find_available_rooms(
    day: date, hour: int, people: int = 1
) -> dict[str, Any]:
    """Find rooms that are available for one hour and seat enough people."""
```